Exhibit numbering, the adjournment time and outside counsel review are three details to settle before draft board minutes are circulated. Exhibits need correct numbers and correct references, and the time the meeting adjourned has to be filled in. Review by outside counsel is conditional: it applies if the company's own process requires it. All three are prompts on the review checklist that Claude is told to add to the draft by the board-minutes skill in Anthropic's corporate-legal plugin.